An engineering lead agent can start three reviewers and a test writer one after another without waiting for any of them to finish. Each start comes back at once, the four threads (isolated conversations, one per subagent) run in parallel, and the findings show up in subsequent turns of the lead. Instructions for the lead should therefore treat merging the findings as a step that comes after the reports arrive. This timing is how spawning works for a coordinator in a Claude Managed Agents multiagent session (beta).